`model_id_overrides` is the setting where a self-hosted Claude Managed Agents server is told about a model newer than its release when `inference.provider` is `vertex` or `foundry`. The `vertex` value sends model calls to Claude Models on Google Cloud (Google managed), and `foundry` sends them to Microsoft Foundry. Under both, add the newer model to `model_id_overrides`, then restart your servers.